Deciding if a particular supplier is allowed to see controlled technical data is a compliance call, and a named person at the plant owns it. Claude is therefore told to leave that judgment alone when preparing a supplier quote package. What remains for it to do is summed up as "notice, stop, and route it there," which is how the `supplier-quote-request` skill of the Claude for Manufacturing plugin describes its job.